Architecture, user experience and business logic are where a developer's attention goes once AI agents take over implementation details, in Anthropic's account. Anthropic presents this arrangement as usable now, saying that what began as an experimental concept has become production-ready and dependable for everyday work. The approach is agentic coding, in which systems like Claude Code carry out entire development tasks autonomously, and the claim comes from Anthropic's article on the key benefits of moving to it.